Searching every API response for an ID that begins with `cagt_` turned up nothing for a developer at an architecture firm. He needs to know which project's Slack channel a Claude configuration event refers to.

The search cannot succeed. Claude Tag events in the Activity Feed identify a channel or workspace by an agent ID with the `cagt_` prefix, and no Claude Tag API response holds that ID. The link to Slack lives in the feed itself, in the `ccr_agent_slack_binding_created` event. It holds three IDs:

- `agent_id`: the `cagt_` ID
- `slack_team_id`: Slack's own ID
- `slack_channel_id`: Slack's own ID, empty for a workspace

He builds a lookup table from these events. The feed may not have recorded one for every channel, for example when setup happened while the Compliance API was off, so the table needs an "unmatched" case. The Claude Tag API is a beta for Claude Enterprise organizations only.